Amir designs conversations for a travel company's support bot. His manager wants every step scripted so that nothing surprises anyone, but early testers say the result feels like a phone menu.

The team behind Conductor, Cresta's agent builder on the Claude Agent SDK, has advice on which parts of an agent need to be deterministic, meaning governed by explicit business rules and controlled tool behavior. They say to harden the enterprise-critical workflows that can never go wrong and leave the rest flexible. Otherwise, they warn, you won't end up with the interactive agentic experience you want.

Renjie Li, Engineering Lead for Cresta Conductor, described the risk: "You don't want to go too deterministic, otherwise you create a giant decision tree trying to map out every possible branch…"

Amir can list the workflows that must work every time, fix rules for those, and give the agent room to adapt elsewhere.